# Briefing: Ethical Preconditions in the `legal-clinic` Plugin

**Subject.** The `cold-start-interview` skill, which sets up Anthropic's `legal-clinic` plugin for a law school clinic, lists four preconditions. They are to be confirmed with the supervising attorney and the school's IT or ethics office before the professor interview begins and before students use the plugin on real client matters.

**1. Account tier and data terms.** The clinic confirms which Claude account tier it holds and what the applicable terms say about client data. The skill notes that Team, Enterprise, Work, Education and individual accounts carry different guarantees on retention, use for training and subprocessor handling. The answer is documented in the plugin config.

**2. Client consent and disclosure.** The clinic reviews ABA Formal Opinion 512 (2024), its state bar's AI guidance if any exists, and Model Rules of Professional Conduct 1.1 (competence), 1.4 (communication), 1.6 (confidentiality) and 5.3 (supervision of nonlawyer assistance). It then decides whether and how to disclose AI use to clients and documents that practice.

**3. Privileged and confidential material.** The clinic documents the rules students must follow: what is pasted into sessions, where outputs are stored, who has access, how long material is retained locally, and how student turnover affects access.

**4. Heightened confidentiality.** According to the skill, immigration, criminal defense, domestic violence, family and some civil rights matters go beyond the baseline because of adversary exposure risk, subpoena risk and safety risk for survivors. Possible safeguards include limiting the facts put into sessions, additional redaction, or keeping the plugin off a given case type entirely.

**Open items.** When any precondition remains unresolved, the skill tells Claude to flag it in the plugin config and to note that students should not use the plugin on real client matters until it is resolved.